**Which settings on a live EFS bucket in S3 are safe to edit later?**

Only `ReviewExpiryDays`. Once the bucket and IAM roles for Enterprise Frontier Safeguards (EFS, in beta) customer-owned storage exist on Amazon S3, setting that value is the one change you can make. Leave these as they were created:

- the bucket
- its bucket policy
- the policy on its KMS key
- the roles that give Anthropic access

Anthropic's checks fail if they find any other change. That covers edits that look harmless, such as adding a statement to the key policy or adjusting one role's permissions.